On the cases she reads every day, a bike shop's repair troubleshooting assistant has climbed steadily. On the cases she set aside, it has barely moved since round two. The developer, who built it on the Claude API, is tempted to lead her write-up with the climb.

An eval hill-climb run with `/claude-api hillclimb` treats improvement on the train split, the cases read while iterating, as supporting detail and not as the claim. The claim comes from the held-out test split.

Train scores still have a job. In the report's per-round table, the train column sits beside the test column, and together they trace the generalization gap: how far gains on studied cases outrun gains on unseen ones. When the columns diverge round over round, as they do for this assistant, the report states that explicitly rather than leaving a reader to notice.